**Q: Steps to send PHI through Anthropic's API?**

Using Anthropic's first-party (1P) API with protected health information (PHI) takes two steps. First, your organization's Primary Owner signs a Business Associate Agreement (BAA) with Anthropic. Second, they reach out to your Anthropic contact or to the Sales team (claude.com/contact-sales) to have this turned on. Signing alone doesn't complete the process. Even after it is turned on, not all API features are covered by the BAA. Anthropic's Implementation Guide for its HIPAA-ready offering, on the Anthropic Trust Center, has the full list of eligible and non-eligible features, so check the features your integration uses against that list.